Marta runs deal execution at a small advisory firm and spends much of her week switching between an AI assistant and the online workspace where her client's sale documents are kept. She wonders whether she could handle that workspace from inside Claude instead.

If her deal files live in Datasite, she can. The Claude marketplace lists a plugin named Datasite, whose tagline is "Manage your M&A data room from Claude". M&A stands for mergers and acquisitions, and a virtual data room is the online workspace used to run such a deal. The plugin connects Claude to the user's own Datasite virtual data room, so Marta can manage that room from Claude. To start, she opens the Datasite listing in the marketplace and uses its "Add to Claude" link.